**MCP client and MCP server: one side per project**

A Model Context Protocol (MCP) project normally implements one of two roles. The MCP server offers functionality such as tools, and the MCP client is what an application uses to communicate with that server. A developer usually writes the client or the server, not both. The Claude Academy course on Claude with Google Cloud's Vertex AI departs from this pattern and builds both in a single project, but it does so only to show learners how the two halves work together.